**How a user starts working with Microsoft 365 data in Claude Desktop on 3P**

Deploying the configuration for the remote Microsoft 365 connector leaves one step to every individual user: signing in. The sign-in happens in the browser, on the tenant's own sign-in page, and the connector becomes available in conversations once the person gives consent there. To launch it, the user selects **Add** next to Microsoft 365 in the **From your organization** list, which appears under **Plugins** in Claude Desktop. This works only after the configuration has been deployed.